**Avoiding lost Claude settings on a channel someone already configured**

Stored Claude Tag settings can vanish for good if Terraform takes over a Slack channel that was set up earlier. Anything missing from `settings` is cleared by the first apply, and Claude may end up on or off as a result. To find out which case you are in, query the beta Claude Tag API, available to Claude Enterprise organizations, for the channel. A match means importing it or writing out each setting worth keeping. No match means you can go ahead and add the `anthropic_beta_claude_tag_slack_channel` resource.